**Finding out who spent what on Bedrock, Agent Platform, or Foundry**

An admin who wants Claude Code costs broken down by developer on Amazon Bedrock, Google Cloud's Agent Platform, or Microsoft Foundry can't get them from Anthropic's analytics, since Claude Code sends no metrics from the cloud back to Anthropic. The data can instead come from the developers' machines, from a gateway the organization hosts, or from a proxy that counts spend by key. Those three routes are, in order, OpenTelemetry export, a self-hosted Claude apps gateway, and an LLM gateway.